**Q: Each of our containers handles exactly one session and then exits. Given that, why does it matter whether `ANTHROPIC_ENVIRONMENT_KEY` is inside?**

Because the key's reach has nothing to do with the container's lifespan. In Claude Managed Agents (beta), the environment key grants access to every session in the environment. The agent's commands in a self-hosted sandbox can read the worker's environment variables, so a key placed there is readable by that agent.

Leave the key on the host that polls for work. The worker in the sandbox doesn't require it: it authenticates with the work item's secret, which Anthropic issues for that session and which you forward as `ANTHROPIC_WORK_SECRET`. Running on the secret alone needs a recent enough worker, such as `ant` CLI 1.32.0 or later (1.33.0 for memory stores).